After a botched database migration, a ticketing startup's lead engineer tries to piece together what happened from terminal scrollback. A colleague had done the work in Claude Code on a laptop, and half the output has scrolled away.

The company is a Claude Enterprise organization, so the Compliance API can return that conversation. Sessions on a user's machine, such as Claude Code or Cowork in Claude Desktop, are called local sessions, and their transcripts come from the messages endpoint. The call needs a Compliance Access Key with the `read:compliance_user_data` scope. An Admin API key gets 403 Forbidden.

```bash
curl --fail-with-body -sS \
  "https://api.anthropic.com/v1/compliance/apps/sessions/local/clls_01HxKpLmNoPqRsTuVwXyZaBc/messages" \
  -H "x-api-key: $ANTHROPIC_COMPLIANCE_ACCESS_KEY" \
  -H "anthropic-version: 2026-10-21"
```

Nothing masks URLs, credentials, or personal data in the response. A database connection string pasted into a prompt comes back as typed, so the transcript must be handled as sensitive.